**Q: My UI sometimes connects to a Claude Agent SDK for TypeScript session while a long tool call is already under way. How can it tell the user what's running?**

Read `description` from the `tool_progress` heartbeat messages that arrive while the call is in progress. Version 0.3.333 of the SDK added that field so that a host that connects in the middle of a call can say what is running.

The field was added for four tools: Bash, PowerShell, Agent and Monitor. When your UI attaches during a call to one of them, it can display the `description` of a heartbeat message even though it missed the start of the call.